**Q: Does switching to the `auto` permission policy take care of forwarded text? Our helpdesk bot copies partner notes into Claude Managed Agents sessions word for word.**

No, the exposure remains. In Claude Managed Agents (beta), outside text can reach the agent in a `user.message` event, and a partner note that your application relays is an example of it. Under the `auto` policy, that text can still be treated as an instruction from you.

Whenever you relay a note, state its origin, for example "The following note came from a shipping partner." A label like that makes the risk smaller without eliminating it. If a note could steer the agent toward a risky step in a session with async tools, where the agent calls tools from scripts, put the approval on the action itself with `always_ask` or with a check in your own code.